**Is the $0.0347 cost in the claude-code-action repo's sample report what a real run costs? I saw it under test/fixtures and wanted to budget from it.**

No, that figure shouldn't be used for budgeting. In the GitHub repository anthropics/claude-code-action, the file `test/fixtures/sample-turns-expected-output.md` is a test fixture: it shows the Markdown "Claude Code Report" expected for a sample run. Everything specific in it is made-up sample data. That covers the file path `/path/to/sample/file.py`, the `example-org`/`example-repo` repository, pull request 123, the token counts such as "150 input, 75 output", and the closing line `**Cost:** $0.0347 | **Duration:** 18.8s`. The fixture is useful for seeing how the report is laid out, but its numbers don't measure any actual run of Claude Code Action.